A word-for-word setup row from `../skills/custom-connector/reference/known-systems.md`, together with a statement that the system is not live right now, is what a person gets when a system fails to be live in the current session despite their plant profile marking it `live`. The row is to be reproduced exactly, not paraphrased. This handling is set by `shared/replies.md`, the reply rules shared by every skill of the Claude for Manufacturing plugin.